Once a user is logged in, Claude Code fetches claude.ai MCP (Model Context Protocol) servers without being asked. There are two ways to prevent this, depending on where the choice is recorded. In a settings file, the right control is the `disableClaudeAiConnectors` setting. As an environment variable, the control is `ENABLE_CLAUDEAI_MCP_SERVERS`, and the value that stops the fetch is `false`.